Players of a text-adventure game each hold a running dialogue with a Claude-voiced narrator. When one player reports a strange scene, the PHP developer matches timestamps by hand to work out which traced requests came from that playthrough.

Labelling each request with an OpenTelemetry conversation ID gives the developer something firmer to go on. The Anthropic PHP SDK accepts the ID for an individual call through `requestOptions`, under the `openTelemetry` key as `conversationId`:

```php
$message = $client->messages->create(
    maxTokens: 1024,
    messages: [['role' => 'user', 'content' => 'I open the cellar door']],
    model: 'claude-opus-5-6',
    requestOptions: ['openTelemetry' => ['conversationId' => 'conv_42']],
);
```

Because the value is set in the request options of one call, it applies to that call. The game passes the playthrough's ID again with each `claude-opus-5-6` request it wants labelled.